**Code review: per-plugin installation in Claude Desktop on 3P**

The change under review adds an entry to `allowedPluginMarketplaces`, the managed-configuration key that puts plugin marketplaces on the Plugins page of Claude Desktop on 3P. The repository is private and is fetched with the user's Git credential.

```json
{
  "source": "github",
  "repo": "example-org/internal-plugins",
  "credentialKind": "userGit",
  "installationPreference": "auto_install",
  "plugins": {
    "release-notes": "required",
    "old-linter": "not_available"
  }
}
```

**Blocking: wrong `installationPreference`.** The `plugins` map works only with `by_plugin`. Under any other value the entry is dropped. The other three values apply to the whole marketplace: `available` (the default) lets users add plugins, `auto_install` installs current and later plugins while leaving removed ones removed, and `required` reinstalls at every sync. On a public host the last two need a pinned source.

**Blocking: name casing.** Our `marketplace.json` calls the first plugin `Release-Notes`. Names in the map must match that file, capitals included.

**Question: the remaining plugins.** Plugins covered by neither a name nor `*` are available, unless our own server marks them. The ticket asks for them to be added by default, so add a `*` line.

**Heads-up: `not_available`.** Besides hiding `old-linter`, this value stops the plugin for users who already have it. The other values the map accepts are `available`, `auto_install` and `required`.

**Rollout.** Update all devices first. An older version adds no plugins and keeps the ones it has.

```json
{
  "source": "github",
  "repo": "example-org/internal-plugins",
  "credentialKind": "userGit",
  "installationPreference": "by_plugin",
  "plugins": {
    "Release-Notes": "required",
    "old-linter": "not_available",
    "*": "auto_install"
  }
}
```